Two Claude Platform features share one grammar pipeline and one set of qualified Zero Data Retention (ZDR) terms. For both, the JSON schema is the only thing cached, for a maximum of 24 hours after its last use, and neither prompts nor outputs are stored. Covered Models come with restrictions. The first feature is structured outputs, which shape a response to a schema. The second is strict tool use, written as `strict: true` on tools.